**First week with the Claude API. I guessed `"skill_id": "word"` for producing a Word report. Is that the right name?**

The identifier is `docx`. It names Anthropic's pre-built Word Agent Skill, which creates and edits documents. Put it in the `container.skills` array of a Messages API request and enable code execution alongside it, since Skills require that tool and a model that supports it. A Python example:

```python
response = client.messages.create(
    model="claude-opus-5-6",
    max_tokens=16000,
    container={
        "skills": [{"type": "anthropic", "skill_id": "docx", "version": "latest"}]
    },
    messages=[
        {
            "role": "user",
            "content": "Write a 2-page report on the benefits of renewable energy",
        }
    ],
    tools=[{"type": "code_execution_20260521", "name": "code_execution"}],
)
```

Afterward, extract the file ID from `response` and retrieve the document through the Files API.